A support-bot team led by Viktor has been receiving copies of its Workspace's conversations in the team's own storage. The project is winding down, and Viktor wants the copies to stop. He guesses that switching to "internal" would merely move them somewhere else.

The setting is `inference_data_privacy.transcripts_storage` on the Claude API's Update Workspace endpoint (`POST /v1/organizations/workspaces/{workspace_id}`, beta organization API). It determines where copies of the Workspace's transcripts and its cases go once the change takes effect; cases are Anthropic's safety findings about those transcripts. With `external`, the copies go to the External Storage named by `external_storage_id`. With `internal`, there is no External Storage, so no more copies are made, which is what Viktor wants.

His request needs the `anthropic-beta` value `efs-2026-10-01` and an OAuth token or a user's or service account's API key. An Admin API key can't set this member.